An IT engineer at an architecture firm is scripting the rollout of the design team's plugin collection in Claude Enterprise. Setting who can use each plugin one at a time is tedious, and she wants one baseline for the whole collection.

The Plugins API, available to Claude Enterprise organizations only, handles this through the marketplace, its term for the collection. `POST /v1/organizations/plugin_marketplaces/{marketplace_id}` sets an organization-owned marketplace's default installation setting and returns the marketplace. It takes an Enterprise Admin API key with `write:plugins`. The request must include `default_installation_preference`, and no other field can be updated here. With the Python SDK:

```python
client = anthropic.Anthropic()

marketplace = client.organization.plugin_marketplaces.update(
    "marketplace_01Lp8uM5qS1yG6tV3aW4kQ7r",
    default_installation_preference="available",
)
print(marketplace.default_installation_preference)
```